A gardening-newsletter tool has a fresh admin credential, and its developer wants proof that it can fetch cases from Anthropic before she schedules anything. On Claude Platform, she tests a Console Admin API key against the beta Safety Cases API by setting `ANTHROPIC_ADMIN_KEY` to the key and listing Safety Cases, here with the Python SDK:

```python
import os
import anthropic

client = anthropic.Anthropic(api_key=os.environ["ANTHROPIC_ADMIN_KEY"])

cases = client.beta.compliance.review.cases.list(limit=100)
for case in cases:
    print(case.id, case.status.type)
```

A 200 response shows that the key can list Safety Cases, even when nothing prints because the list is empty. With a 401, 403, or 404, it can't: she checks that the whole key was sent, then creates another Console Admin API key and tries again. Should the new key return 403 or 404, the API isn't available to her organization.